The bar-prep-questions skill in the law-student plugin of Anthropic's claude-for-legal repository sets the difficulty of its MBE mode, the multiple-choice mode, at bar level. It distinguishes this from law school issue-spotter difficulty, which it says is higher. In the skill's words, "Bar questions are about knowing the black-letter rule and applying it cleanly."